The web fetch tool on Claude Platform is available on every model and is eligible for zero data retention (ZDR), with restrictions that apply to Covered Models. Versions `web_fetch_20260209` and later are, by default, not eligible for Legacy ZDR or EFS ZDR, because they use dynamic filtering: Claude writes and runs code to filter fetched content before it reaches the context window. Setting `"allowed_callers": ["direct"]` on the tool turns dynamic filtering off:

```json
{
  "type": "web_fetch_20260209",
  "name": "web_fetch",
  "allowed_callers": ["direct"]
}
```